Niklas Gustavsson of Spotify was at first a bit worried about using agents in the company's monorepos, its very large repositories. Prior tools had shown issues with indexing and similar things, and Spotify's backend is more than 20 million lines of code. Discussing Claude Code on Office Hours, without naming a model version, he said Claude turned out to work "amazingly well" in those repositories. He noted that this required iterating on Spotify's CLAUDE.md files to get Claude to understand the tooling the company uses.